Now that the Claude Files API has left beta, PHP code that still sends a beta header for file uploads is due for an update. The header to move away from is `files-api-2025-04-14`. Its replacement is no header at all: calls go through `$client->files`, for example `$client->files->upload()`. That route has a version requirement, so the installed Anthropic PHP SDK needs to be 0.43.0 or later.